Marta runs IT for a small language school and wants a service that listens for news from Zoom about classes starting and ending. She needs a starting skeleton that keeps the secret out of the code and shows what traffic arrives.

The Zoom plugin, in the partner-built folder of the anthropics/knowledge-work-plugins repository, includes a rest-api skill example called webhook-server.md. It contains a complete production Express.js server for Zoom webhooks, the POST requests Zoom sends when events happen. The setup takes the secret and the port from environment variables, falls back to port 3000, parses JSON bodies, and logs each request's timestamp, method and path:

```javascript
const WEBHOOK_SECRET_TOKEN = process.env.ZOOM_WEBHOOK_SECRET;
const PORT = process.env.PORT || 3000;

app.use(express.json());

app.use((req, res, next) => {
  console.log(`${new Date().toISOString()} - ${req.method} ${req.path}`);
  next();
});
```

Marta sets `ZOOM_WEBHOOK_SECRET` and, optionally, `PORT`.